Jonas builds mobile apps alone and wants Claude Code to read web pages without interrupting him. He has seen two suggestions for his `allow` list and can't tell which one also affects the shell commands that Claude runs in the sandbox.

Either rule ends the fetch prompts: with a bare `WebFetch` (the tool name alone) or with `WebFetch(domain:*)` in `allow`, Claude fetches without asking. They part ways on sandboxed commands. The bare rule doesn't change which hosts those commands can reach. `WebFetch(domain:*)` additionally lets sandboxed commands reach any host that his sandbox settings don't refuse.

If Jonas wants both fetches and sandboxed commands opened up, he writes:

```json
{
  "permissions": {
    "allow": ["WebFetch(domain:*)"]
  }
}
```

The wildcard requires Claude Code v2.1.172 or later to match fetches. For fetches only, he uses `"allow": ["WebFetch"]`.